Last quarter, someone at Leila's publishing house set up the company's manuscript-tracking tool server on claude.ai. Leila, an admin, now wants Claude to use it in team channels. She is searching old messages for the URL so she can register it again.

The URL isn't needed. To choose an MCP server for Claude Tag, Leila goes to **Organization settings > Claude Tag**, selects the **Claude's connectors** tab under **Claude's access**, and clicks **Add**. A server in the list with a **Custom** badge is one the organization has already added on claude.ai, and she selects it directly. She then signs in to the server or enters fixed headers.

Adding a server from this tab turns it on in every workspace and channel unless its host is already listed there.